Before decoding the value of an enforced setting from Anthropic's Compliance API, branch on the label that accompanies it. That label is one of `data_retention`, `provisioning_mode`, `string_list`, `integer` or `boolean`, and it determines the value's shape. It lives in the row's `type` field, beside `name` and `value`. Rows built from those three fields fill the `settings` array that `GET /v1/compliance/organizations/{org_uuid}/settings` returns, inside an object whose own top-level `type` is `effective_organization_settings`.